Priya maintains a plugin that her team uses inside Claude Code, Anthropic's agentic coding tool. She has just rewritten part of it and wants evidence that it still performs well. She also wants results that a teammate can reproduce, rather than her own impression from a few manual tries.

Claude Code 2.1.269 added a command for this, `claude plugin eval`. It runs a plugin's eval suite, meaning its set of evaluations, against Claude Code and returns scored, reproducible results. The output comes in two forms: JSON and an HTML report. Priya can keep the JSON for comparison and open the HTML report to read through the scores.

To see which options the command accepts, she runs:

```bash
claude plugin eval --help
```